"How high can I set the output limit and still get the whole reply in one piece?" asks the developer of a farm cooperative's annual-report builder. Her Python job waits for a finished response, saves it to a document, and has no code for handling text that arrives bit by bit.

The Anthropic Python SDK requires streaming once `max_tokens`, the cap on generated tokens, goes above about 21k. A non-streaming call to the Claude Messages API therefore stays under that mark, and 20000 is a suitable value for a very long output:

```python
response = client.beta.messages.create(
    model="claude-opus-5-6",
    messages=[{"role": "user", "content": prompt}],
    max_tokens=20000,
)
```

If `response.stop_reason` is `max_tokens`, the report used the full allowance and was cut off. Asking for a limit beyond roughly 21k means moving the job to a streaming request, such as one opened with `client.messages.stream`.